Placing students in fixed reading-level tracks is ruled out by the ELA (English language arts) reference of Anthropic's `k12-lesson-differentiation` skill. A student's tier is supposed to rest on what this particular lesson shows, and the teacher plan has to say outright that results from the formative check, the lesson's readiness prompt, can change it. The wording that does this job is required by rule R5, which calls it flexible-grouping language.